Hannah's automation started as a personal project, and now several colleagues in other regions want to run it and change the wording. She wonders where the instructions should live and whether she needs something elaborate.

One reference point is the weekly sales digest that field marketer Adam Ward built at Anthropic with Claude Code. The prompt behind it, meaning the instructions Claude follows, is a markdown file. Ward's colleagues run that file for their own segments. The team started from a shared Google Doc and moved to GitHub once more people needed to edit it.

The number of editors was what prompted that move. Hannah could follow the same order: keep the instructions in a shared document while few people touch them, and move the file to GitHub when the group of editors grows.